Eligible organizations can now ask Anthropic for a record of the occasions on which Anthropic's own staff read their retained content. Two kinds of retained content are covered: Claude Messages API content and Claude Code content. Each such read by Anthropic personnel is logged as an event. The feature that provides this record is called Access Transparency, and Anthropic's claude.com changelog announced that it is available to request.